**What does the S&P Global earnings preview show on share price and peers?**

Figures 5-8 of the `earnings-preview-single` skill's report handle that. Figure 5 is a 1-year price line with vertical annotation lines at earnings dates, labeled with the quarter and the 1-day post-earnings move. Figure 6 indexes performance versus competitors to 100, with the subject company as a thick solid line and competitors as thinner dashed lines. Figure 7 plots LTM P/E (latest price over the most recent four quarters' EPS) as horizontal bars, with the subject in navy. Figure 8 is a table of Ticker, Company, Mkt Cap, LTM P/E, NTM P/E (based on the next four quarters' consensus EPS), YTD % and 1-Yr %.